**Q: Captions count as recording events in the Zoom plugin's quick reference for the Zoom Video SDK for Web, right? I was looking for them next to `recording-change`.**

They have a category of their own. The quick reference table in the partner-built Zoom plugin for Claude puts `caption-message`, `caption-status` and `caption-enable` under Transcription. Recording contains only `recording-change` and `individual-recording-change`. Chat is a third, separate row, listing `chat-on-message`, `chat-privilege-change` and the `chat-file-*-progress` events. The asterisk there is a wildcard: the full reference describes `chat-file-upload-progress`, fired during file upload, and `chat-file-download-progress`, fired during file download.